**Q: We treat the approved harness sha in our Claude API skill eval runner as the thing that keeps unattended runs safe. Reasonable?**

No, that gives the sha more credit than it deserves. It is a change detector: it notices edits to the files it digests and nothing else. The `node_modules/` directory is outside its coverage, and so is anything that is missing from the `harness_paths` list in `_state.json`. A change in either place goes unnoticed by the gate.

The real boundary appears when the hillclimb loop (`/claude-api hillclimb`, which adds and tests variants round by round) allowlists the runner command so that rounds can run unattended. From that point the allowlist entry is what bounds security, not the sha.